An accountant who keeps the books for a yoga studio has a mixed list at the end of the month. The studio collects money through Razorpay, and he needs to see what customers paid, what was given back, what came in through scanned codes at the front desk, and how it all matches what was settled. He would prefer to ask in plain sentences.

The Razorpay plugin for Claude, listed in the Claude marketplace, covers that list. It lets users query payments, orders, refunds and settlements through natural conversation. It also lets them track QR code transactions, monitor payment links, review payout history and generate settlement reconciliation reports. The accountant can therefore put a question about refunds to Claude, follow it with one about QR code transactions, and finish by asking for a settlement reconciliation report.